**Being asked before a mod Claude wrote is loaded**

If you want Claude Code (v2.1.287 or later) to ask before it loads a mod, meaning an event-handling plugin that Claude wrote, timing matters. Either begin a fresh session in `default` or `acceptEdits` permission mode, or change to one of those modes before you ask for the first mod of the session. No such question is guaranteed in `auto` or `bypassPermissions` mode, where hot reloading can be turned on unprompted and the mod loads at the end of the turn.